**Is it true that a background subagent in Claude Code pushes a slow shell command into the background after a few minutes, whichever provider I'm on?**

Yes. Since Claude Code 2.1.318, background subagents move a shell command to the background after 3 minutes, and they do so on all providers. The stated reason is the prompt cache: moving the command to the background keeps the cache from expiring while the command runs. So if a background subagent starts a shell command that is still going at the 3-minute mark, expect it to be moved to the background at that point.